# Questions and answers: validating images before sending them to Claude

**Which file types can Claude vision take?**
Four formats are supported: JPEG (`image/jpeg`), PNG (`image/png`), GIF (`image/gif`) and WebP (`image/webp`).

**What happens with an animated GIF?**
Only frame one is used, because animations are not supported.

**How large can one image be?**
Dimensions may go up to 8000x8000 px, with a stricter limit for API requests of more than 20 images. The size limit depends on where the image is sent:

| Destination | Maximum per image |
| --- | --- |
| Claude API | 10 MB, base64-encoded |
| Claude Models on Google Cloud (Google managed) | 10 MB, base64-encoded |
| Amazon Bedrock | 5 MB, base64-encoded |
| claude.ai | 10 MB |

An image that is 7 MB after base64 encoding fits the Claude API limit but exceeds the Amazon Bedrock limit.

**How many images fit at once?**
A claude.ai message accepts 20. An API request accepts 600, except on models with a 200k-token context window, where the maximum is 100.

**Why can a request fail with fewer than 600 valid images?**
The total request size has its own limit, which is 128 MB on the first-party Claude API and set separately on other platforms. Base64 images are embedded in the request body, so many of them can reach that limit first. The Files API helps: upload each image once and reference the returned `file_id`, as in `{"type": "image", "source": {"type": "file", "file_id": file_upload.id}}`, where `file_upload` is the result of `client.files.upload` in the Python SDK. File sources are unavailable on Amazon Bedrock and Claude Models on Google Cloud (Google managed), which take base64 only.

**Does the Files API remove the problem entirely?**
No. A request referencing many large images may still fail below the 600 count. Downsample or otherwise reduce file sizes before uploading.